A developer behind a contract-review tool on the Claude API has two ideas for making it quicker: caching the long house style guide, and asking for shorter replies between tool calls. She has been running her entire test suite for every tweak, and the bill is climbing.

The rule in Claude API latency work is to pick the cheapest measurement route that can still see the change. Prompt caching, a shorter prompt or a per-call setting shows up on one request shape, timed with a probe (a small timing run against that request). Her caching idea fits there. Anything that changes what the model sees or writes across a task needs the whole eval, the project's quality test set. Shorter replies in an agent change what happens next, so that idea goes to the full eval. The caching change must also meet the eval before she calls it a win.